One shared "bots" account for all agents seemed simplest to the developer at a construction equipment rental firm. Those agents run on a self-hosted Claude Managed Agents deployment and call an MCP server, with Keycloak accepting their workload authorization grants.

Keycloak doesn't check `agent_id`, so separate users take the place of that check. Each agent and each subagent has its own user. The developer gets every existing agent's ID and scopes from the deployment's operator, adds a user with no group, and assigns only the roles of that agent's scopes on the **Role mapping** tab. The `default-roles-` role that Keycloak adds can stay. Each user is then linked to its agent.

New agents need the same steps, repeated after the operator has set up their server. Until the operator has done that, the deployment can refuse to save an agent that names the MCP server.